`setup.enabled: true` is the default in the Helm chart for MCP tunnels on Claude Platform (research preview), and the chart calls the resulting mode Managed mode. The same mode is known as programmatic access or the programmatic flow. Credentials reach the tunnel's containers without any long-lived secret being copied by hand. The mode has one stated prerequisite: a Workload Identity Federation rule with the `workspace:manage_tunnels` scope.